The Legacy zero data retention (Legacy ZDR) arrangement for the Claude API extends to Claude Code in one case: Claude Code is run with pay-as-you-go API keys that belong to a Commercial organization, and that same organization holds the arrangement. Claude Code accessed through Claude Enterprise is handled under a separate offering, ZDR for Claude Code on Claude Enterprise.